Several busy projects in Keiko's operations report show exactly 5,000 conversations, week after week, and she suspects a bug in her export job.

The figure comes from `chats_count` in the response of the Claude Compliance API's "Get project details" endpoint, `GET /v1/compliance/apps/projects/{project_id}`. That field gives the number of conversations in the project: its chats or, when the boolean `is_coordinated` is true, its remote sessions, counted up to 5,000. Because of that ceiling, her report is better off labeling such a value as "5,000 or more". Despite its name, the field does not always refer to chats, so she should check `is_coordinated` before choosing a column heading.

A separate field in the same response, `attachments_count`, holds the number of attachments in the project. A record might show `"chats_count": 14` alongside `"attachments_count": 3`.